Mintlify, the developer documentation platform, evaluated multiple AI providers before selecting Claude. It used one metric for each of two products: resolution rate for its AI documentation assistant, and merge rate for its documentation agent, which generates pull requests to fix outdated docs. According to Anthropic's case study on Mintlify, Claude consistently outperformed the alternatives on both metrics.